After an outage, Fatima asks Claude Code to summarize the root cause. She wants that summary in a team message, and the full debugging conversation attached to the postmortem. So far she has been dragging her mouse across several screens of terminal output.

Claude Code has a command for each job. To take only the most recent answer, she types:

```
/copy
```

This puts the last response on her clipboard, ready to paste into the message. To keep the entire exchange, she types:

```
/export
```

This writes the whole conversation to a file, which she can attach to the postmortem. The two differ in scope and destination: `/copy` sends the last response to the clipboard, and `/export` sends the whole conversation to a file.